Porting a Claude tool-use integration from Python to PHP or Java means renaming the setting that selects among `auto`, `any`, `tool` and `none`: in those two SDKs it appears in camel case as `toolChoice`. A move to Go or C# uses `ToolChoice` instead. Underneath each of these names is one Claude API parameter, `tool_choice`, which decides whether Claude may answer directly, must call a tool, or can't call tools.